The `Message` object that ends a streamed call is built by the Claude API C# SDK itself. It holds the response content, the tool inputs, the stop reason and the usage. A stream delivers its response in small incremental pieces called deltas, but C# code should not join those deltas to recreate the `Message`. The SDK already does that job, and the finished object is available in a single statement:

```csharp
Message message = await client.Messages.CreateStreaming(parameters).Aggregate();
```

Here `client` is the SDK client and `parameters` is a `MessageCreateParams`.